A chess coaching site lists model IDs in a config file, one per subscription tier. Its developer is adding answers that credit the site's opening guides and needs to confirm that each tier's model can do it.

The feature is search results on Claude Platform: `search_result` content blocks, which Claude can cite. Supported models, by family:

- Opus: `claude-opus-4-5-20251101`, `claude-opus-4-6`, `claude-opus-4-7`, `claude-opus-4-8`, `claude-opus-5`, `claude-opus-5-5`, `claude-opus-5-6`
- Sonnet: `claude-sonnet-4-6`, `claude-sonnet-5`, `claude-sonnet-5-5`, `claude-sonnet-5-6`
- Haiku: `claude-haiku-4-5-20251001`, `claude-haiku-5-5`
- Fable: `claude-fable-5`, `claude-fable-5-1`, `claude-fable-5-2`
- Mythos: `claude-mythos-5`, `claude-mythos-5-1`, `claude-mythos-5-2`, `claude-mythos-preview`

A config that gives the free tier `claude-haiku-4-5-20251001` and the premium tier `claude-fable-5-2` needs no model change, because both are on the list. Two IDs carry a date suffix, the Haiku 4.5 and Opus 4.5 ones. Whichever model is chosen, each guide's block needs `"citations": {"enabled": true}`, since citations are off by default.